**Q: Which IAM roles for the Claude Tag BigQuery service account? I was going to put Data Viewer on the project and call it done.**

It needs two roles, and Data Viewer belongs on datasets rather than on the project:

- **BigQuery Data Viewer** (`roles/bigquery.dataViewer`) on each dataset Claude should query. Granting it on those specific datasets, not on the project, is what limits Claude to reading only those datasets.
- **BigQuery Job User** (`roles/bigquery.jobUser`) on the project, so the service account can run query jobs.

With both grants in place, Claude Tag can run read-only queries against the datasets you chose. These grants are where dataset access is decided, since the connector has no dataset setting of its own.